**Extracting themes from customer calls with Claude Cowork**

A quarter's worth of sales calls holds a great deal of customer feedback, but it sits in separate transcripts. The transcript theme extractor, a Claude Academy sales use case estimated at 10 minutes, has Claude Cowork turn those transcripts into a themes brief: a one-page document for product and marketing that lists what customers are saying, grouped into themes that are counted and quoted.

The work happens in a working folder on the user's machine. Into it go the transcript exports, any themes brief from an earlier period, and a theme taxonomy (the team's list of theme names) if one exists. Once pointed at that folder, Cowork reads each transcript where it sits and covers the full quarter in a single pass. It saves the brief to the same folder, beside the transcripts it drew on, so findings can be traced back to them.

Three choices in the request shape the result. The first is evidence: the user asks for a count, the best one-line quote and the list of accounts for every theme. With those, product and marketing can judge how big a theme is and hear it in the customer's own words. The second is audience. Saying that the output is for product and marketing steers Cowork toward a brief that leads with what those teams act on, instead of a spreadsheet or a raw dump of clusters. The third is length. A one-page limit forces themes to be ranked by frequency, which keeps the long tail of one-off mentions from burying the few themes that matter.